**Workflow run: first and last events**

A workflow run, in Managed Agents (beta) on the Claude API, is background work that the session's agent starts. Two events bound it in the session event stream. The created event, `BetaManagedAgentsWorkflowRunCreatedEvent`, is emitted once per run, ahead of the run's other `workflow_run.*` events. At the other end, `workflow_run.status_ended` (`BetaManagedAgentsWorkflowRunStatusEndedEvent`) is also emitted once per run and is the last of that run's `workflow_run.*` events.